# `client.beta.user_profiles.eligibility_lists` (Anthropic Python SDK)

`client.beta.user_profiles.eligibility_lists` is a beta resource of the Anthropic Python SDK with three methods, each of which sends a GET request. `retrieve(eligibility_list_id)` calls /v1/user_profiles/eligibility_lists/{eligibility_list_id} and returns a `BetaEligibilityList`. `list(**params)` calls /v1/user_profiles/eligibility_lists and returns a `SyncPageCursor[BetaEligibilityList]`. `download(eligibility_list_id)` calls /v1/user_profiles/eligibility_lists/{eligibility_list_id}/content and returns a `BinaryAPIResponse`. In the example, `client` is the SDK client and `params` holds keyword arguments.

```python
one = client.beta.user_profiles.eligibility_lists.retrieve(eligibility_list_id)
page = client.beta.user_profiles.eligibility_lists.list(**params)
content = client.beta.user_profiles.eligibility_lists.download(eligibility_list_id)
```